To decide whether Claude Desktop migrates users' earlier work into an organization or skips that migration, an admin changes one setting in the Enterprise Admin Console. The path is **Organization settings > Desktop 3P > Capabilities**, and the setting sits under the **Claude.ai data import** heading. There the admin clicks the switch labeled **Automatically import earlier third-party sessions** and finishes with **Save changes**.